The developer of a recipe-suggestion app already has a key that his monthly spending script uses. It starts with `sk-ant-admin01-`. To avoid juggling secrets, he plans to reuse it in the backend that asks Claude for dinner ideas.

That plan won't work, because his key is an Admin API key, and an Admin API key can't call Claude. Claude Platform has two kinds of API key, each named for its main job. A Developer API key works with the APIs that call Claude, such as Messages, Files and Managed Agents. An Admin API key works with the APIs that manage and report on an organization, such as the Admin API and the Compliance API.

His recipe backend needs a Developer API key, listed on the Claude Console's **API keys** page. The spending script keeps the Admin API key.